**I set `sandbox.enabled` in my Claude Code settings, but Bash commands still prompt me. Which key gives me fewer prompts?**

Regular permissions is the default sandbox mode, so `sandbox.enabled` alone keeps your usual approvals. The mode that approves most sandboxed Bash commands for you is auto-allow, which needs two keys set to `true` in `~/.claude/settings.json`:

```json
{
  "sandbox": {
    "enabled": true,
    "autoAllowBashIfSandboxed": true
  }
}
```

Consider the risk first. Under auto-allow, commands can change or delete files without a prompt in any folder that sandboxed commands can write to, and a script written there can later run outside the sandbox. Some commands still prompt, such as those matching an ask rule like `Bash(git push *)`. In Claude Code v2.1.345 and later, auto-allow doesn't approve commands while you're in the auto permission mode.